To find out how large a prompt is before Claude processes it, a developer on Claude Platform works through the Messages API, which is where the token counting feature is offered. The same pre-send measurement cannot be had from Managed Agents, whose support status for token counting is "Not available." Anyone deciding where to check prompt size ahead of a request should look to the Messages API rather than to Managed Agents.